**I thought the set of MCP servers was locked once a conversation starts. My user connects a new integration ten turns in. Do I have to start over?**

Starting over isn't necessary. The MCP connector, the beta Messages API feature for using tools on remote Model Context Protocol servers, lets you add a server partway through a conversation when you also send the `inline-tools-2026-09-15` beta header.

That header goes in addition to an MCP beta header that supports pinned tool lists, meaning `mcp-client-2026-09-15` or `mcp-client-2026-11-21`. Send only one of those two, and choose one that your platform accepts. Beta names share the `anthropic-beta` HTTP header, separated by commas:

```
anthropic-beta: mcp-client-2026-09-15,inline-tools-2026-09-15
```